**The `peer-video-state-change` event (Zoom Video SDK for Web)**

`peer-video-state-change` fires in the Zoom Video SDK for Web when another participant's video state changes. Its payload carries `action` and `userId`. On `'Start'` the app attaches the participant's video and appends the returned element; on `'Stop'` it detaches the video. The Zoom plugin's video-sdk/web skill, in Anthropic's knowledge-work-plugins repository, says rendering is event-driven and apps must listen for such events.

```javascript
client.on('peer-video-state-change', async (payload) => {
  const { action, userId } = payload;

  if (action === 'Start') {
    const element = await stream.attachVideo(userId, VideoQuality.Video_360P);
    container.appendChild(element);
  } else if (action === 'Stop') {
    await stream.detachVideo(userId);
  }
});
```